**Copied our standard `fallbacks` list into a new agent that declares the wait tool. Instant 400. Fix?**

If the message includes `uses async tools, which that model does not support`, a model in that list lacks support for async tools. Declaring the wait tool is enough for a Messages API request to count as using async tools, as is having a running or late tool result in `messages`.

Check each entry in `fallbacks`. For every model without support, either delete the entry or swap in a model that does support async tools. If deleting leaves no models at all, leave the `fallbacks` field out of the request.